A 400 error on a Claude API request whose `tool_choice` type is `any` or `tool` is what models lacking forced tool use return. Requiring exactly one tool call through those types is unavailable there. The alternative is a limit of at most one call per response, which still permits a text-only reply. It is configured with `tool_choice` type `auto` and `disable_parallel_tool_use: true`.